**Writing $25.00 as a Managed Agents spending limit**

Twenty-five dollars is written `"2500"` in a Claude Managed Agents CreateSession request (beta header `managed-agents-2026-04-01`), because the figure is counted in cents and sent as an integer string. Typing `"25"` would mean 25 cents. US dollars are the sole currency. The number is a hard cap, and what it measures is the session's spend at list prices. It is optional and goes in the `budget` field:

```json
"budget": {
  "type": "limit",
  "max_list_cost": { "amount": "2500", "currency": "USD" }
}
```